The Claude Science desktop app, the old standalone program that ran on a computer or a Linux server, had two closing dates. Access ended on December 16, 2026 in general, and on January 8, 2027 for Enterprise. These dates concern the separate app only. Claude Science itself continues as something users turn on in Claude.